**Sizing a worker pool from the request quota**

*Our batch runner works out concurrency from three OpenAI headers: limit, remaining and reset for requests. Since Claude accepts the OpenAI SDK, all three names carry over, right?*

Two of the three do. When an OpenAI SDK client calls the Claude API through Anthropic's compatibility layer, `x-ratelimit-remaining-requests` and `x-ratelimit-reset-requests` are fully supported under the names you already use. The limit is the exception: `x-ratelimit-limit-requests` is not returned, and the request limit is in `x-ratelimit-requests`. Change that one lookup in your runner.

The limits behind these headers are Anthropic's standard ones for the `/v1/messages` endpoint. Anthropic intends the compatibility layer mainly for testing and comparing models, so for most use cases a long-term runner belongs on the native Claude API.